**Why would a light job get a 429 from the Claude Compliance API?** *My directory sync makes few calls, but a teammate's Activity Feed poller runs at the same time.*

Both jobs spend the same allowance. Every endpoint under `/v1/compliance/*` shares a single rate limit of 600 requests per minute, and it is counted for each parent organization, the top-level container of a Claude Enterprise tenant. A busy Activity Feed poller therefore uses up requests that your directory sync would otherwise have.

A standalone Claude Console organization, meaning one with no parent organization, gets the 600 requests per minute for that organization. The remote session endpoints also carry a second request budget on top of the shared limit.